**Q: Claude Opus 5 on Amazon Bedrock answers my effort system message with `Extra inputs are not permitted`, even though I'm sending the beta value. Shouldn't an unsupported model say so more clearly?**

The wording depends on the platform. A per-message effort change (beta) sent to a model that lacks the feature, such as Claude Fable 5, normally returns this 400 error:

```
output_config.effort requires a model that supports per-turn effort; this model does not
```

On Amazon Bedrock, those unsupported models return `Extra inputs are not permitted` instead, and so does Claude Opus 5. Claude Opus 5 supports per-message effort on the Claude API but isn't among the Bedrock models. Claude Opus 5.5 is supported on both Amazon Bedrock and `bedrock-runtime`.